**Q: Once the roadmap is generated, am I on my own for telling execs and engineers about it?**

The workflow continues past that point. As its last step, the roadmap-update skill in Anthropic's Product Management plugin tells Claude to make follow-up offers. The first is to format the roadmap for a specific audience, as an executive summary, with engineering detail, or in a customer-facing form. The second is to draft communication about the roadmap changes. A third offer is conditional: if a project management tool is connected, Claude is told to offer to update ticket statuses. All three are framed as offers for the user to take up.